Listing Claude Code managed settings across RBAC (role-based access control) groups produces summaries: `GET /v1/organizations/claude_code/managed_settings/rbac_groups` yields `Page<BetaClaudeCodeRbacGroupManagedSettingsSummary>`. Deleting one group's settings uses `DELETE /v1/organizations/claude_code/managed_settings/rbac_groups/{rbac_group_id}` and yields `BetaDeletedClaudeCodeRbacGroupManagedSettings`. Rust code reaches these two beta requests in the Anthropic Rust SDK through `list(RbacGroupListParams)` and `delete(RbacGroupDeleteParams)` on `client.beta().organization().claude_code().managed_settings().rbac_groups()`.

```rust
// params: RbacGroupDeleteParams
client
    .beta()
    .organization()
    .claude_code()
    .managed_settings()
    .rbac_groups()
    .delete(params)
    .await
// returns BetaDeletedClaudeCodeRbacGroupManagedSettings
```